**`billing_policy` request parameter (Anthropic Java SDK, beta)**

`billing_policy` is a request parameter for which the Anthropic Java SDK added beta support in version 3.10.0, released on 2026-11-17. Several billing-related errors came with the same version: the `contract_spend_limit_reached` error code on messages, the `user_profile_billing_not_authorized` error code, and error codes for linked billing refusals.